**Q: Why would a security tool bother blocking access to code instead of just reporting the bugs in it?**

The Default Attack Surface Reduction stage of Anthropic's Claude Security plugin for Claude Code compares the two directly. A vulnerability report removes one bug. A reachability gate, a change that keeps attackers from reaching a piece of code, puts every bug in the gated code out of an attacker's reach, including bugs that nobody has found yet.

The stage names the highest-leverage targets as complex code that can move in one of two ways. The first is from pre-authentication to post-authentication reachability, so an attacker must authenticate before reaching it. The second is from 0-click, where no victim action is needed, to 1-click, where a victim has to do something.